**Claude Fable 5.2 thinking blocks: two ways they get dropped**

Claude Fable 5.2 thinking blocks, which carry earlier reasoning through a conversation, are tied to both a model and an account. If a router or fallback hands the conversation to Claude Fable 5, that model can't read them and runs without them. If a stored conversation is replayed through a different account, the API drops them. The second loss is avoidable: replay through the account that produced the conversation or through an account linked to it.